**Q: Since updating a federation issuer in the Claude API is a partial update, I assumed I could send one key inside `jwks` and it would merge with the rest. Correct?**

No, `jwks` does not merge. Update Federation Issuer (`POST /v1/organizations/federation_issuers/{federation_issuer_id}`) is partial at the level of top-level parameters, but setting `jwks` replaces the issuer's entire JWKS configuration, meaning its signing-key setup, in one step. Send the complete configuration you want the issuer to end up with, including the parts you mean to keep. The value is one of three types, `JWKSDiscovery`, `JWKSExplicitURL` or `JWKSInline`, or it can be null. If you are only changing something else, such as `name`, leave `jwks` out of the request body.